"[Quick Prep]" is the marker that the briefing guide of the Common Room plugin's weekly-prep-brief skill assigns to prep for a same-day meeting. For such a meeting, the guide tells Claude to skip confirmation and produce a compressed version of the prep. That version has three parts: a company snapshot, the top signals and 1-2 talking points. The plugin is partner-built and sits in Anthropic's knowledge-work-plugins repository.